Unleash Feature Flags, a Claude Code plugin in the Claude marketplace, includes two skills and one MCP server. The skills are named `featureops` and `migrate-gitlab-flags`. The first manages feature flags with Unleash, and the second migrates a codebase from GitLab Feature Flags to an Unleash v8 server. The third component is the bundled Unleash MCP server.